**People keep setting up Claude Tag routines in different channels. Do I have to visit every channel to find and stop the ones we no longer need?**

No. If you are an Owner of the Claude organization, open the Claude Tag Activity page at `claude.ai/admin-settings/claude-tag/audit` and go to the **Scheduled work** tab. It lists the routines set up in channels across the whole organization, and its **Scope** filter narrows the list.

Each row has a **⋮** menu with actions such as **View details**, **Pause** or **Resume**, and **Delete**. For a routine you aren't sure about, open **View details** to see which member created it. You can pause it while you check with that person, then resume or delete it from the same menu.